Pasting the keys directly, with no JWKS URL in use, is how a Keycloak realm receives the key set of a self-hosted Claude Managed Agents deployment that signs workload authorization grants. The administrator enters the deployment's issuer URL, switches off **Use JWKS URL**, and puts the key set into **Validating public key**. These choices are made while adding the deployment as an identity provider of the kind Keycloak calls **JWT Authorization Grant**.